Last month a bookkeeper had Claude learn how she writes so it could draft emails to prospective clients. Now she has a new batch of leads and does not want to repeat the whole exercise. With the outreach-composer skill in Anthropic's Small Business plugin, she should not have to.

Step 1 of the skill tells Claude to read the shared voice profile, the saved description of the owner's writing habits, before writing anything. If a profile already exists there, Claude is to use it and skip to Step 2, where each message is grounded in something real about the prospect. The skill gives two reasons: rebuilding the profile every time wastes the owner's patience, and it produces drift. Claude builds a profile from evidence only when none exists.